**Q: Before I try `/research-synthesis` from Anthropic's Design plugin, what does the finished report look like?**

The skill's output template is a Markdown report. It opens with a header that identifies the study:

```markdown
## Research Synthesis: [Study Name]
**Method:** [Interviews / Survey / Usability Test] | **Participants:** [X]
**Date:** [Date range] | **Researcher:** [Name]
```

Seven sections follow, in this order: Executive Summary, Key Themes, Insights → Opportunities, User Segments Identified, Recommendations, Questions for Further Research, and Methodology Notes. The Executive Summary is meant to be short, a 3-4 sentence overview of the key findings. The template is defined in `design/skills/research-synthesis/SKILL.md` in the anthropics/knowledge-work-plugins repository.